Intercepting Claude API traffic from Rust, PHP or Go involves two pieces of Anthropic SDK middleware syntax: one passes the request onward, and one attaches the middleware when the client is created. For passing the request to the next handler, Rust has `next.run(request)`, PHP has `$next($request)`, and Go has `next(req)`. For attaching two middleware, Rust chains `.middleware(first).middleware(second)`, PHP supplies the array entry `'middleware' => [$first, $second]`, and Go passes `option.WithMiddleware(first, second)`.